Release day is close, and Kofi has five small checks on his list: recent history, a feature branch, one suspicious commit, a teammate's pull request, and the login folder. He used to export a separate diff for each one.

Claude Code's `/code-review` command, which looks for correctness bugs, can be pointed at each of them with a target:

```text
/code-review HEAD~15..HEAD
/code-review main...my-feature
/code-review abc1234^..abc1234
/code-review 1234
/code-review src/auth
```

The first covers his last 15 commits. The second compares one branch against another, with three dots. The third reviews a single commit, where `abc1234` is the commit's hash. The fourth names a pull request by number, and the fifth a file or directory path. These readings do not carry over to `ultra`, where Claude Code interprets the target differently.